# Pull request description: weekly report of Claude Tag Bundle credentials

## What this change does

It adds a Python job that prints the credentials held by our support Bundle. A Claude Tag Bundle stores the credentials that Claude uses to call outside services from Slack, and the job reads them through the Claude Tag API (beta, Claude Enterprise organizations only).

```python
import anthropic

client = anthropic.Anthropic()

credentials = client.beta.organization.claude_tag.bundles.credentials.list(
    "capp_011CZkZjLP1cWxj5EtMmdgbq"
)

for credential in credentials:
    print(credential.id, credential.display_name, credential.read_only)
```

## Notes for reviewers

**Key scope.** The job only reads, so the Enterprise Admin API key in `ANTHROPIC_API_KEY` needs `read:claude_tag`. The `write:claude_tag` scope is for making changes, and this job makes none.

**No paging code.** The endpoint returns a paginated list ordered newest first. Iterating over `credentials` pulls additional pages automatically.

**Rows we didn't create.** Expect entries that our pipeline never added. The list also covers credentials that people set up outside the API, in claude.ai for example.

**The third column.** `read_only` marks credentials that the API can't update or delete, such as those of a type it can't add. A future cleanup or rotation job has to skip rows where it's `true`. If that job is written in Java or PHP the field is `readOnly`, and in C# or Go it's `ReadOnly`.

**Secrets in the output.** There are none to print, because the API leaves the secret out of every response. For a `bearer` credential, `auth` lists the type and header names only.

## Possible follow-up columns

Each `bundle_credential` object also has `bundle_id`, `allowed_hosts`, `path_prefixes`, `created_at`, `updated_at` and `last_used_at`. The last of these is `null` on a credential that was just created.